Code that looks for an agent's plan only in the streamed response text can miss it. Besides answering directly in the message stream (the ideal outcome), the agent might call the Write tool and put the plan in a custom path, or in `~/.claude/plans/`, which is Claude's internal plan system. These three possible outputs are a pitfall of Claude Agent SDK plan mode, the Python `permission_mode="plan"` setting, so capture logic has to cover each one.